**I'm annotating a list of the Claude API paths our service calls. I figured `/v1/environments` is just infrastructure config, so the Managed Agents data handling terms wouldn't reach it. Can I leave it unmarked?**

Mark it. The data handling terms for Claude Managed Agents (beta) name three applicable endpoints, and environments is one of them:

* `/v1/agents`
* `/v1/sessions`
* `/v1/environments`

All three get the same annotation. They're not eligible for zero data retention (ZDR), with an exception only for self-hosted Managed Agents under Legacy ZDR. They're also not eligible for HIPAA, a status that covers every Managed Agents sub-feature, self-hosted workers included. For the sessions row, you can add that sessions are stateful and that transcripts are kept until you delete them.